A front-end developer named Mei receives design work as tickets. Her squad tracks them in Linear, the marketing team uses Asana, and a recently acquired group uses ClickUp. She wonders which of these the design plugin in Anthropic's knowledge-work-plugins repository already covers.

Ticketing tools come under the project tracker connector category, written `~~project tracker` in plugin files as a placeholder for the tracker the user connects. The plugin includes three MCP servers (connectors to outside tools) here: Linear, Asana and Atlassian (Jira/Confluence). Shortcut and ClickUp are listed as other options. Mei's squad and the marketing team are both covered by included servers. The group on ClickUp would connect an MCP server for it themselves, which fits because any MCP server in the category works.